Notes that wander off subject and folders that turn messy are separate problems with separate prompt fixes. For scope, a coding agent's prompt might say "Only write down information relevant to the billing service refactor in your memory system." For mess, wait and see before adding anything: Claude is already told to keep its directory organized by the built-in tool description, so a tidiness reminder is worth adding only when clutter shows up anyway. Neither addition is required to use the Claude API memory tool, the feature that stores Claude's files between sessions.